# Preflight Checklist: Before the First `ant` Call to Claude Platform on AWS

Work through this list in the shell that will run `ant`, Anthropic's CLI for the Claude API.

**1. Version.** AWS support begins at `ant` 1.42.0. `ant apply` needs a newer release than that.

**2. Selector present.** Export both values, or pass `--aws-region` and `--aws-workspace-id`:

```sh
export AWS_REGION="<region>"
export ANTHROPIC_AWS_WORKSPACE_ID="<workspace-id>"
```

Three things switch `ant` to AWS: the workspace ID, the `--aws-region` flag, or an AWS API key. A shell that only has `AWS_REGION` is not switched.

**3. Competing credentials gone.** `ant` takes the first credential that matches its precedence order, and several rank above the AWS settings. Clear them:

```sh
unset ANTHROPIC_API_KEY ANTHROPIC_AUTH_TOKEN ANTHROPIC_PROFILE
unset ANTHROPIC_GOOGLE_CLOUD_PROJECT ANTHROPIC_GOOGLE_CLOUD_WORKSPACE_ID ANTHROPIC_GOOGLE_CLOUD_LOCATION
```

Also drop `--profile` from your commands and confirm that no Workload Identity Federation variables are set.

**4. URL override, if any, uses the AWS name.** To change the gateway URL, use `--aws-base-url` or `ANTHROPIC_AWS_BASE_URL`. On this platform `ant` does not use `--base-url` or `ANTHROPIC_BASE_URL`.

**5. Result confirmed by reading.** Run `ant auth status` and check that AWS is the active credential. The command reports which credential source and profile won, along with details such as the `Config dir` and a token's `expires` time. Treat it as a report for a person to read. Its exit code is not a health check, so do not chain a deployment step on it.

**6. Worker excluded.** `ant beta:worker` doesn't read the AWS settings from step 2, so passing this checklist says nothing about that command.